An internal-tools engineer is building an MCP server for colleagues who work in Claude Code. Their installs are of different ages, and before relying on one protocol feature he needs to know the oldest version that will do.

The feature is MCP elicitation, and the mcp-server-dev plugin in Anthropic's claude-plugins-official repository records the requirement in its version pins: Claude Code 2.1.76 or later. The pin table in the `build-mcp-server` skill's `versions.md` writes it as "Claude Code ≥2.1.76 for elicitation" and points to where it is stated, at line 15 of `elicitation.md` and lines 43 and 76 of `build-mcp-server/SKILL.md`. The plugin treats this as a version-sensitive claim, and it was last verified in 2026-03. By that pin, a colleague on a release earlier than 2.1.76 falls short of the requirement and one on 2.1.76 meets it.